**Q: Reviewing a pull request modeled on the minimal Claude Managed Agents Java example. The author says async tools are on, yet the `AgentCreateParams` chain shows no trace of it. What am I missing?**

Look at the other call. The minimal example enables async tools when the session is created, so the setting appears on `SessionCreateParams` and is absent from agent creation. The line to check for is `.asyncTools(...)`:

```java
var session = client.beta().sessions().create(SessionCreateParams.builder()
    .agent(agent.id())
    .environmentId(environment.id())
    .asyncTools(BetaManagedAgentsSessionAsyncToolsEnabledParams.builder().build())
    .title("Quickstart session")
    .build());
```

`BetaManagedAgentsSessionAsyncToolsEnabledParams` is built with an empty builder and comes from `com.anthropic.models.beta.sessions`. If that line is in the pull request's `client.beta().sessions().create(...)` call, the author has matched the example.